Getting a working Model Context Protocol (MCP) server in front of users takes four steps in Anthropic's guidance for developers. The server is first tried against real Claude, then checked against the pre-submission checklist, then submitted to the Anthropic Directory, and finally the developer is advised to ship a plugin that wraps the server with skills. These steps apply only after the server is running. Together they make up Phase 6, "Test in Claude and publish", of `build-mcp-server`, the entry skill of the `mcp-server-dev` plugin in `anthropics/claude-plugins-official`.